**Trying a Messages API parameter in the Console**

Learning what a Messages API parameter does is easier with the request and its result in view. The Claude Console has a tool that accepts all Messages API parameters and shows, run by run, the complete SDK request and the API's response, with templates for features such as code execution and web search. Anyone looking for Workbench will find this tool in its place: since August 18, 2026, it has been playground, at platform.claude.com/playground.